**`CLAUDE_CODE_USE_ANTHROPIC_GOOGLE_CLOUD` and `ANTHROPIC_GOOGLE_CLOUD_WORKSPACE_ID`**

`CLAUDE_CODE_USE_ANTHROPIC_GOOGLE_CLOUD` is a required Claude Code environment variable for Claude Models on Google Cloud (Anthropic managed). Setting it to `1` sends Claude Code's model requests to that provider. `ANTHROPIC_GOOGLE_CLOUD_WORKSPACE_ID` holds your workspace ID, a value starting with `wrkspc_`, and is also required, with one exception: it can be omitted when `ANTHROPIC_GOOGLE_CLOUD_BASE_URL`, which replaces the base URL that Claude Code builds, is set.